**Is the problem the value you sent or the key you sent it for?**

Setting a project tag (beta) through the Claude Admin API can fail on either half of the tag. If the value violates one of the rules that tag values must obey, replace it with one that complies; the API marks this case with `invalid_tag_value`. If the tag key, meaning the name under which the value is set, is archived, the API marks it with `tag_key_archived`. Each is a `400` error.